Four squads share one hotel concierge bot: one picks the model, one writes the instructions, one owns the booking tools, and one manages chat history. When prompt cache reads on the Claude API collapse, each squad blames another, and the `usage` fields show only that the prefix broke.

Cache diagnostics settles the question on platforms that offer it. This opt-in feature compares a request with the previous one server-side. Send a `diagnostics` object on every request, setting `previous_message_id` to `null` first and to the previous response's `id` afterward. On later turns, read `diagnostics.cache_miss_reason.type`. It names where the two requests diverged: the model, the system prompt, the tools, or the message history. That maps directly to the squad to call. The values `previous_message_not_found` and `unavailable` point at nobody, since they mean no comparison was made.